Common attacks through locally run Model Context Protocol (MCP) servers depend on something the server receives for free: an MCP server launched as a plain process of your account can get at your environment, files and keychain. Cutting off that default access removes what those attacks rely on, even if the barrier is imperfect. This is the case for running the server in a container, which strips away the default access while falling short of being an impenetrable boundary.